**Q: Auto-reload topped up my Console balance even though I still have included credits from my Max plan. Is that a bug? I thought it only fired when everything was nearly gone.**

That's expected behavior. Auto-reload, which adds purchased credits when a balance hits the threshold you set, looks only at your purchased balance. When that balance reaches the threshold, a reload happens regardless of how much included credit is left.

Spending order is a separate rule. In the linked Claude Console organization, the API credits that come with a Claude Max, Ultra, or Team plan are used up first. Credits you bought are drawn on after the included ones.